The Dash plugin for Claude has four capabilities, all built around docsets, which are the documentation sets installed in Dash, the macOS API documentation browser. It can list the installed docsets, search across documentation and code snippets, load full documentation pages, and enable full-text search for specific docsets. Full-text search is switched on docset by docset.